Before meeting her partners, the owner of a furniture workshop on MYOB asks for cash on hand, phone numbers for late-paying customers, and a four-year sales trend.

Each request meets one of three hard MYOB limits that the report-builder skill in Anthropic's Small Business plugin says to state in the report rather than discover mid-run. First, MYOB gives receivables and payables but no bank or cash balances, so Claude is told to say that a cash position is unavailable and not to substitute receivables. Second, MYOB offers no customer contact detail, only names and balances. Third, reporting covers the current and prior two financial years. A four-year comparison is not available, and the skill has Claude say so instead of returning a short series that looks complete.